# Decision guide: choosing how to share a doc in Claude Docs

A new doc in Claude Docs is private to the person who created it. To share it, open the doc and click "Share," as with any artifact. The Claude app for iOS and Android can't change sharing settings.

## What your plan allows

| Plan | Sharing options |
|---|---|
| Free | Anyone who has the link; no invitations |
| Pro, Max, Ultra | Anyone who has the link, or people invited by email |
| Team, Enterprise | Specific people, a group, or everyone in the organization; people outside it only when an Owner allows it |

On Enterprise plans, email invitations are off by default.

## Invitation or link for someone outside your organization

**Invite them** when they need to do more than read. Invited people need a Claude account and sign in to open the doc, and people in your own organization need an account too. Someone invited from outside your organization can ask their own Claude to work on the doc, limited to the access you gave them.

**Turn on "Anyone with the link"** when reading is enough, because people who use the link can only view. Whether they must sign in depends on the doc's age. Most docs created after 4 PM PT on December 14, 2026 open without signing in or having a Claude account, while older docs require sign-in.

**Look at the doc's content before relying on a link.** Readers who aren't signed in don't see comments, charts, diagrams, or some other parts. A report built around charts would be incomplete for them.

Both outside options depend on your plan and your organization's settings permitting them.